**`stoppedByMessage` on search results (TypeScript Agent SDK)**

`stoppedByMessage` is an optional boolean in two result types of the TypeScript Agent SDK: `GlobOutput`, returned by the `Glob` tool, and `GrepOutput`, returned by the `Grep` tool. It is `true` when a message sent to Claude stopped the search, which means the results may be incomplete. The field requires Claude Code v2.1.354 or later.

```typescript
stoppedByMessage?: boolean;
```